**Finding a server's prompt in the Claude Code command list**

To spot a prompt from an MCP server among Claude Code's commands, look for two names joined by a colon: first the one chosen for the server when connecting it to Claude Code, then the prompt's own. Say developers connected their server as `rooms`, and it offers a saved message called `book_team_meeting`. After they type `/`, the list shows this entry:

```plaintext
/rooms:book_team_meeting (MCP)
```